`organization_id` is the argument in the Anthropic Terraform provider's `provider "anthropic"` block that names the organization to manage. Running `ant auth status` in the `ant` CLI shows the organization's ID. A second argument, `workspace_id`, is optional and also pins the workspace that the resources live in.

```terraform
provider "anthropic" {
  # The organization to manage. `ant auth status` shows its ID.
  organization_id = "00000000-0000-0000-0000-000000000000"

  # Optional: also pins the workspace the resources live in.
  # workspace_id = "wrkspc_00000000000000000000000"
}
```